**Three prompts, one long report, Claude Python SDK. How do I batch them with the report cached?**

Build the `system` blocks once, mark the report block with `cache_control` for prompt caching, and repeat those blocks in each `Request` sent to the Message Batches API:

```python
import anthropic
from anthropic.types.message_create_params import MessageCreateParamsNonStreaming
from anthropic.types.messages.batch_create_params import Request

client = anthropic.Anthropic()

system = [
    {"type": "text", "text": "You analyze business reports."},
    {
        "type": "text",
        "text": "<document>",
        "cache_control": {"type": "ephemeral"},
    },
]
prompts = {
    "summary": "Summarize the report.",
    "risks": "List the main risks.",
    "actions": "List the recommended actions.",
}

message_batch = client.messages.batches.create(
    requests=[
        Request(
            custom_id=custom_id,
            params=MessageCreateParamsNonStreaming(
                model="claude-opus-5-6",
                max_tokens=1024,
                system=system,
                messages=[{"role": "user", "content": prompt}],
            ),
        )
        for custom_id, prompt in prompts.items()
    ]
)
```

Note the two import paths: the params type comes from `anthropic.types.message_create_params`, while `Request` comes from `anthropic.types.messages.batch_create_params`. Identical blocks raise the likelihood of cache hits, which in batches are best-effort.